**I maintain a library whose users force tools on Claude Fable 5. What replacement should I document for Claude Fable 5.2, given that setups vary?**

Forced `tool_choice` returns a 400 error on Claude Fable 5.2, so document three paths:

1. **A real tool call is wanted:** use `tool_choice` `auto`, name the tool in the instruction, and set `strict: true` on the tool so the call matches its schema.
2. **The tool existed only to get schema-valid JSON:** use JSON outputs.
3. **The organization uses customer-managed encryption keys:** neither strict tool use nor JSON outputs is available on Claude Fable 5.2 or Claude Mythos 5.2. Keep `auto` and the instruction, omit `strict: true` and `output_config.format`, and validate the tool input or output in code.